Seven days after archiving, a recording becomes eligible for removal from Zoom in the Zoom plugin's Recording Download Pipeline example. The database query selects records that meet two conditions:

```javascript
archived_at: { $lt: new Date(Date.now() - 7 * 24 * 60 * 60 * 1000) },
deleted_from_zoom: false
```

Every selected record's `meeting_uuid` goes to `deleteZoomRecording`, the helper that sends Zoom the DELETE request, after which the record is updated to `deleted_from_zoom: true`. The function running this sequence is `cleanupOldRecordings`.